**A handful of odd IP addresses keep showing up in my server logs. If I add the IPGeolocation.io plugin to Claude, which tools deal with security checks and finding an abuse contact?**

Three tools in the IPGeolocation.io MCP Server apply. For IP security there are `check_security` and `bulk_security_check`, and for abuse contact lookup there is `get_abuse_contact`. Note the word order in the names: the bulk tool is `bulk_security_check`, whereas the other is `check_security`. If your list of addresses grows long, bulk operations in this MCP server from ipgeolocation.io use a default cap of 1,000 items per request.